Rafael's company uses Claude through Claude Platform on AWS. He found a command for looking up an encryption key record, but it expects an Anthropic API key and `api.anthropic.com`, while he holds AWS credentials.

On Claude Platform on AWS, the beta Get External Key endpoint, which retrieves one external key config (a CMEK key record in the caller's organization) by ID, takes a request signed with SigV4, the AWS signing scheme:

```bash
curl https://aws-external-anthropic.$AWS_REGION.api.aws/v1/organizations/external_keys/$EXTERNAL_KEY_ID \
    -H 'anthropic-version: 2026-10-21' \
    --aws-sigv4 "aws:amz:$AWS_REGION:aws-external-anthropic" \
    --user "$AWS_ACCESS_KEY_ID:$AWS_SECRET_ACCESS_KEY" \
    -H "x-amz-security-token: $AWS_SESSION_TOKEN" \
    -H "anthropic-workspace-id: $ANTHROPIC_AWS_WORKSPACE_ID"
```

The region appears twice, in the host name and in the `--aws-sigv4` value. The access key ID and secret go in `--user`, the session token in `x-amz-security-token`, and the workspace ID in `anthropic-workspace-id`. Rafael sets those variables and `EXTERNAL_KEY_ID` before running the command.